# Pull request comments on a driver's error handling

The change under review is a Python driver for the Claude SDK's beta browser toolset, a subclass of `BetaAbstractBrowserToolset20260801`. Its members, the methods that perform browser actions, currently let library exceptions escape.

**Comment 1: uncaught exceptions.** The description says an escaping exception "is harmless because the run survives." It does survive: the SDK sends Claude an error result in the form `ClassName: message` (`Error: message` in TypeScript) and continues. The message, though, is whatever the library wrote, and the SDK doesn't hide local paths in a member's error text. Catch the exception inside the member and raise your own error:

```python
raise ToolError("The element could not be clicked.")
```

Claude reads that message as an error result and the run carries on. In TypeScript, throw the `ToolError`. Among the error types, only `ToolsetUsageError` halts the run, and Claude sees nothing for it.

**Comment 2: other unfiltered text.** Paths also pass through untouched in the line an action like `left_click` returns, in a failed download's error, and in a dismissed dialog's message. Check what the driver puts in each.

**Comment 3: policy messages.** The file policy's refusal names a directory on the host. A `ToolError` raised by a URL policy, a file policy or the `confirm` approval callable is delivered to Claude word for word, so remove the path.

**Comment 4: URLs.** The driver reports a download's `file:` URL. Claude reads tab URLs, download URLs and the URL returned by `navigate` as the driver wrote them. The SDK's cleanup is limited to converting control characters and line breaks to spaces, trimming the ends and truncating at 4,096 characters. A `file:` path, `data:` contents, or a username or password in the URL will be visible to Claude.